**Q: What's `ANTHROPIC_WORK_SECRET` for? I thought `ANTHROPIC_ENVIRONMENT_KEY` was the only name I had to know for a self-hosted Claude Managed Agents sandbox.**

There is more than one. `ANTHROPIC_ENVIRONMENT_KEY` is part of self-hosted sandboxes in general, while `ANTHROPIC_WORK_SECRET` comes up in connection with memory stores in those sandboxes.

Two settings go along with it: `memory_sync_interval` and `memory_sync_deletions`. If your self-hosted setup uses memory stores, those are the three names to look up, and all of them are covered on the Self-Hosted Sandboxes page of the Managed Agents docs on platform.claude.com. Keep in mind that key custody is the customer's responsibility with a self-hosted sandbox. The separate Memory page describes the memory resource's shape, scoping and lifecycle.